Tasklet is a productivity software startup based in North America and built on the Claude Platform. A Tasklet user describes what an agent should do, and the agent reasons through how to accomplish it, rather than following workflow branches mapped out in advance. All of this runs in the cloud, so Tasklet's agents keep working 24x7, including after the user closes their laptop.